`allowedEgressHosts` controls which public websites the MCP App (interactive widget) of a remote managed MCP server can show inside it, such as a map or a video player, in Claude Desktop on 3P 20.10192.0 or later. A website appears only if the widget names its host in full and the key covers that host with an entry that isn't an object. While the key is unset, widgets show no websites. The feature doesn't work in a HIPAA-ready organization on the Enterprise Admin Console. Claude's shell commands and Web Fetch can also reach a host that is added for a widget.